**Editing a classifier inside a pull request**

A pull request that rewrites a classifier's question is not judged by the rewritten version, because a branch's own copy of the files is never the one executed. What Claude Approvals uses is the definition and prompt on the default branch, in the classifier's folder under `.claude/classifiers/`. Approvals also treats that folder's contents, such as `def.yml` and `prompt.md`, as protected files. This applies to the Claude Approvals public beta on Team and Enterprise plans.